**Q: Is Claude's Tool access setting a desktop-only thing? I mostly use my phone and assumed I'd be left out.**

It isn't limited to the desktop. Tool access modes, which decide how the connectors (connected services) you've added are loaded into a conversation, are available for all users on Claude, Cowork, Claude Desktop, and Claude Mobile. Claude Mobile covers both iOS and Android, so your phone qualifies on either system. The three modes are Auto, Always available, and On demand, with Auto as the default.